**How to add error messages to a tool in version 2 of the MCP Python SDK**

In version 2 of the MCP Python SDK, every tool is a Python function, and the tool's error messages belong inside that function. The steps below use `book_room`, a tool that books a meeting room by its ID through a booking API.

1. Import the exception class with `from mcp.server.mcpserver.exceptions import ToolError`.
2. List the problems the tool can run into, such as a room ID that doesn't exist.
3. For each problem, write a check that detects it. An `if` statement is one kind of check.
4. Under each check, add a `raise ToolError(...)` line and put the error message between the parentheses. That line ends the function and delivers the message to Claude.
5. Word the message so that it tells Claude what went wrong and what to do next.

```python
from mcp.server.mcpserver.exceptions import ToolError

@mcp.tool()
async def book_room(room_id: int, day: date, hour: int) -> dict[str, Any]:
    response = ...  # send the booking to the booking API
    if response.status_code == 404:  # no room has this ID
        raise ToolError(
            f"No room has the ID {room_id}. "
            "Call find_available_rooms to look up the room's ID."
        )
    ...
```

The first string names the problem. The second points Claude to `find_available_rooms`, the server's other tool, which lists each available room's name and ID.

Use `ToolError` for this job because it does two things at once. It sends your message, and it sets `isError` to true. `isError` is the field in each tool result that is true when the tool failed. Returning the message, or raising an ordinary Python exception, does only one of the two.